**We already run a dedicated pharmacy agent with its own compliance setup. When a shopper asks our main commerce agent something in that area, how should the two agents work together?**

For a domain such as pharmacy or financial services that already has a purpose-built agent with its own compliance surface, Anthropic's commerce agents guide (September 2, 2026) says the right move can be a hand-off. The domain agent takes over the task and works with the user directly, through its own loop, until the task is done.

The guide separates this from delegation by ownership of the conversation. A hand-off makes the domain agent the user's counterpart. Delegation keeps the orchestrator in that role, bouncing the domain agent in and out within a single turn and degrading on every exchange.